Recruiters at a staffing firm open a Slack channel for each big client, and a script adds Claude with guidance text and a model in the same call. One morning the model value has a typo and is refused. The script's retry logic has to know what survived.

The Claude Tag API (beta, for Claude Enterprise organizations only) treats the `settings` object as all or nothing. If any value in it is refused, the API stores no setting from that request, so the valid `instructions` were dropped along with the bad `model`.

The setup itself is a separate matter: a channel that the request set up stays set up. The recovery is to correct the model and send both values again with Update Slack Channel:

```json
{"settings": {"instructions": "Summarize candidate notes as bullet points.", "model": "opus"}}
```